"I have a GPU workstation and Claude Code is running. What do I type to get the binder design workflow?" asks a computational biologist who has just been handed his first campaign at a new lab.

He needs two commands, entered inside Claude Code. The first adds Anthropic's `anthropics/life-sciences` marketplace, and the second installs the Binder Gauntlet skill from it:

```
/plugin marketplace add anthropics/life-sciences
/plugin install binder-gauntlet@life-sciences
```

Installing the skill does not finish the preparation. Binder Gauntlet, which designs and checks de novo miniprotein binders, requires Claude Code on a machine with a GPU, and the open-source design tools must already be installed. His workstation meets the GPU condition, so the remaining question is whether those tools are in place before he starts a run.